**`system` and `model` in `agent_with_overrides`**

`system` and `model` are optional fields of `agent_with_overrides`, the form of `agent` on `POST /v1/sessions` (Claude API beta, Managed Agents) that overrides a saved agent's values. `system` supplies a replacement system prompt of up to 400,000 bytes of UTF-8 text; null clears the agent's prompt and omission preserves it. `model` accepts a model string such as `claude-opus-5-5` or a `model_config` object; when it is omitted, the agent's model is used.

```json
{
  "type": "agent_with_overrides",
  "id": "AGENT_ID",
  "model": "claude-opus-5-5",
  "system": "Review code for bugs."
}
```